# Which part of the Claude Code Review dashboard answers your question?

Claude Code's Code Review feature, which has Claude review pull requests (PRs), reports its organization-wide activity at claude.ai/analytics/code-review. The page is divided into PRs reviewed by Code Review, Code Review cost, Code Review feedback, Code Review findings, and Repository breakdown, five sections in all. Start from your question and pick the matching section.

**"How many pull requests were reviewed each day?"** Open **PRs reviewed by Code Review**. It gives a per-day count of reviewed pull requests for whichever time range is selected.

**"How severe were the issues that reviews reported?"** Read **Code Review findings**. It counts findings day by day and groups them by severity level, drawing on the reviews Claude posted during the selected time range.

**"What has Code Review spent this month?"** Check the **Code Review cost** card, which shows month-to-date spend. The current month must be selected, because with any other selection the card displays no amount.

**"Which repository accounts for the activity?"** Use **Repository breakdown**. For every repository it lists PRs reviewed, comments resolved, and review runs, along with an estimated cost, and it offers a per-PR view. Its costs are list-price estimates, before discounts or credits, and they cover only reviews Claude posted on a pull request.

**"Did developers address the issues raised?"** Look at **Code Review feedback**, which counts the comments auto-resolved for that reason.

**"What amount will match the invoice?"** The dashboard is the wrong place for this one. Its cost figures can differ from the invoice, so use the Anthropic bill.